On one shop floor everyone says "traveler" and "bay", and the production manager fears that reports full of other terms will be ignored by her supervisors. Step 5 of the `onboarding` skill in the Claude for Manufacturing plugin addresses this by mapping vocabulary. Claude is told to capture the plant's own word for each join key, meaning an identifier used to match records across data sources, and for each organizational unit. The purpose is that every output of the plugin speaks the plant's language. The skill describes it as a short step that "changes every report they ever read". Vocabulary is not taken from a single uploaded document: Claude needs two consistent sources, or it asks.